An internal search tool at a publishing house takes one text parameter, `q`. Devon, who maintains it, is moving the server to the newer library generation and wants to know how the description of that input has to change.

The two versions of the MCP (Model Context Protocol) TypeScript SDK differ in both the Zod version and the schema form. Zod is the library that defines input schemas. SDK v1 uses `zod ^3` and passes a raw shape, meaning a plain object of fields. SDK v2 uses `zod ^4.2.0`, a different import line and a schema wrapped in `z.object`:

```typescript
// v1, zod ^3
import { z } from "zod";
// inputSchema: { q: z.string() }
```

```typescript
// v2, zod ^4.2.0
import * as z from "zod/v4";
// inputSchema: z.object({ q: z.string() })
```

Anthropic's mcp-builder skill lists raw-shape schemas among the things not to use in a v2 server, so Devon wraps each one.